**Occasionally a request gets refused by a classifier and my pipeline just stops. What's the term for dealing with this on Claude Platform?**

Look for "refusals and fallback". It is the Claude Platform topic that addresses this situation, and it has two parts: handling the classifier refusal, and retrying the request on another Claude model. That second step is the fallback.

For your pipeline, this means a refusal can become a case you plan for. If the step runs on Claude Fable 5.1, for example, you handle the refusal and send the request to a different Claude model instead of halting the whole run.